A plant manager wants the morning report's view of the floor to reflect his actual machines, and he expects the general setup interview to have recorded them. In the Claude for Manufacturing plugin, that record is an optional part of the config profile under the heading `### Floor layout - <site>`, and onboarding is not what writes it. Only the setup turn of the `daily-production-report` skill does, and only after the person confirms each machine. What it writes follows the shape defined in `shared/contracts/floor-layout.md`.

So the manager gets his layout by going through that skill's setup turn and confirming the machines one by one. The config profile is the setup file skills read by heading match, and the layout is one of the optional additions that serve the morning report's floor view.